A user reading the report of an eval-based latency search on a Claude API workload can check approved budget against spending under the heading "the rules written beforehand". The same user may ask what was eliminated in the first pass, which number decided it, and what was left out. Those answers concern sets of changes switched on together and tried on mixes of model, effort and thinking, and they appear under "combinations by configurations". The measured search adds both headings to the standard latency report.